Fullscreen rendering in the Claude Code CLI makes its most noticeable difference in terminal emulators where rendering throughput is the bottleneck. The VS Code integrated terminal, tmux, and iTerm2 are examples of such environments. This research preview mode addresses two specific annoyances: the terminal's scroll position jumping to the top while Claude is working, and the screen flashing as tool output streams in.